The finance lead at a small travel agency keeps asking Dayo how many tokens one run of the booking-inquiry agent consumes. So far Dayo has been guessing from character counts.

Each Claude message yielded by the Anthropic Python SDK's beta tool runner, which loops through tool calls, carries exact counts in `message.usage.input_tokens` and `message.usage.output_tokens`. The Claude Cookbook compaction tutorial of November 24, 2025 (SDK 0.74.1 or later) reads both on every turn and keeps running totals:

```python
total_input = 0
total_output = 0

runner = client.beta.messages.tool_runner(
    model="claude-sonnet-4-6",
    max_tokens=4096,
    tools=tools,
    messages=messages,
)

for message in runner:
    total_input += message.usage.input_tokens
    total_output += message.usage.output_tokens

print(f"Total tokens: {total_input + total_output:,}")
```

In this code `client` is `anthropic.Anthropic()`, `tools` lists his `@beta_tool` functions, and `messages` holds the prompt. Printing the two values inside the loop gives Dayo the per-turn figures as well.